**Q: Java dev here. Can't find `UnsupportedMCPValueError` to catch around `BetaMcp.mcpResourceContents(resource)`. Wrong name?**

Wrong name for Java, yes. When one of the Anthropic SDK's client-side MCP helpers can't convert a Model Context Protocol (MCP) value because the Claude API doesn't support it, the Java SDK throws `AnthropicInvalidDataException`.

| SDK language | Error | How it surfaces |
| --- | --- | --- |
| Java, C# | `AnthropicInvalidDataException` | Thrown |
| Go | `UnsupportedValueError` | Returned as an error |
| Other languages with the helpers | `UnsupportedMCPValueError` | Thrown |

Possible causes are unsupported content types, unsupported MIME types, and resource links. Resolve resource links with your MCP client before converting them. In Java, the helpers come from the separate `anthropic-java-mcp` artifact, which requires Java 17 or later.